A family office analyst asks for a recap of recent funding for the first time and gives no dates. His colleague, who defined her sectors earlier, makes the same request. Step 1 of the funding-digest skill in the S&P Global plugin, which establishes coverage and period, treats the two differently. For a returning user like the colleague, Claude is told to check conversation history for a prior watchlist of sectors or companies and use it. For a new user, Claude asks for at least one sector (for example "AI, Fintech, Biotech"), optional specific companies to supplement the sector coverage, and a time period. The period defaults to the last 7 days, with alternatives such as "last 2 weeks" or "this month". The exact `start_date` and `end_date` are then calculated from the period.